**Seeing Claude calls in a travel site's request traces**

A travel-booking site follows each customer request through its services on a monitoring dashboard. The step that asks Claude for an itinerary is missing from that picture, so a developer has begun wrapping every call in hand-written code that records the request and reports it.

The Anthropic TypeScript SDK (`@anthropic-ai/sdk`) can do this recording through OpenTelemetry tracing. For every request that it sends, the SDK emits a span, which is the trace record for a single operation. There is one condition: the application has to register an OpenTelemetry tracer provider, the component that collects spans.

The developer therefore registers a provider in the application and leaves calls such as `client.messages.create()` unwrapped. The spans can then be sent to the site's observability platform. Anthropic's guide "Set up OpenTelemetry with the Anthropic SDK" covers the steps for delivering them.